On Amazon Bedrock (`platform = "bedrock"`), the Anthropic Terraform provider leaves a resource in Terraform state when the Bedrock project is missing or when Claude Managed Agents isn't available to the AWS account in the configured `aws_region`. A run that tries to read or delete a resource in that situation halts, and the message it reports is `Cannot tell whether the resource exists`.